**`worktreePath` and `worktreeBranch` (Claude Code `Agent` tool)**

`worktreePath` and `worktreeBranch` are conditional keys in the `"completed"` output of Claude Code's `Agent` tool, read in the Python Agent SDK from `UserMessage.tool_use_result`. `worktreePath` is present when Claude Code kept the subagent's worktree. `worktreeBranch` is present when Claude Code created that worktree with git. Each key is omitted when its condition doesn't hold.

```python
{
    "status": "completed",
    # other keys not shown
    "worktreePath": str | None,
    "worktreeBranch": str | None,
}
```